**Placeholder advice results**

A placeholder is what the client sees in place of advice with some advisor models in Claude Managed Agents (beta). The advisor is the second model an agent consults, and the agent itself still reads the full advice. This affects migrations, because a new agent model might pair only with an advisor of this kind. If your code reads the advice, check how consultations work before you change the agent's model or the advisor's model.